**Q: Two use cases on my plate: a chat UI that shows Claude's progress, and a nightly script that just saves the answer. Does the SDK tool runner suit both?**

It does, because the Claude SDK tool runner (beta) can be consumed in two ways. For the chat UI, iterate over the runner. It yields every message from Claude, including the intermediate ones that request tools, so you can display each step. For the nightly script, let it run to the end and take the final message directly. In Python the two styles are:

```python
# Chat UI: every message
for message in runner:
    print(message.content)

# Nightly script: final message only
final_message = runner.until_done()
```

Choose one style according to whether the intermediate messages matter. Other languages differ: TypeScript code awaits the runner, and PHP code calls `runUntilDone()`.